Working in C#, a developer at a wholesale bakery gives the ordering agent a lasting set of supplier notes. Two wishes remain: the weekend job should only consult those notes, and it should be told to look at holiday lead times first.

Both are settings on the memory store resource in Claude Managed Agents. A memory store (beta) holds text documents that carry over between sessions, and it is attached when a session is created.

- `access` decides whether the agent may write. Left out, it is `read_write`; the weekend job needs `read_only`.
- `instructions` carries guidance for that one session on how to use the store. The agent sees it next to the store's name and description, and it may not exceed 4,096 characters.

Neither setting is required. The C# and Go SDKs capitalize them as `Access` and `Instructions`.